If you ask for proof that a brand-new Access Transparency event is in your transparency log (beta) and receive `404`, the request may simply be early, so retry after a short delay. The proof depends on a signed checkpoint whose history covers the event's position. Anthropic publishes a fresh checkpoint whenever the log grows, and the covering one normally arrives very soon after the event shows up. From that point the log can serve the event's inclusion proof.